**`file_upload` path restrictions**

`file_upload`, an optional member of the Claude API's browser use tool (`browser_toolset_20260801`), receives paths that Claude writes while reading untrusted pages. Without restrictions, a malicious page could direct the upload of any file the executor (your code running the calls) can read to a site the page controls. Enable the member only if the executor resolves each path, following symlinks and `..` segments, and accepts nothing outside a dedicated, allowlisted upload directory. That directory should hold only files meant for the task.